`anthropic.MessageBatchListParams` is the second and last argument of `ListAutoPaging` on `client.Messages.Batches` in the Claude Go SDK, following the context. The method lists Message Batches (asynchronously processed Messages API requests), and it takes no batch ID. The struct has a `Limit` field, whose value is wrapped in the `anthropic.Int` helper, for example `Limit: anthropic.Int(20)`.

```go
params := anthropic.MessageBatchListParams{Limit: anthropic.Int(20)}
iter := client.Messages.Batches.ListAutoPaging(ctx, params)
```